**`client.beta.deployments`: lifecycle methods**

`client.beta.deployments` manages deployments in Claude Managed Agents (beta) from Python and TypeScript:

```
client.beta.deployments.create
client.beta.deployments.update
client.beta.deployments.pause
client.beta.deployments.unpause
client.beta.deployments.run
client.beta.deployments.archive
```

The methods `pause`, `unpause` and `run` are particular to deployments, and resources such as agents, environments and vaults do not have them. The equivalent Go method names are not yet documented.